Changing a spreadsheet that already exists without losing its formulas or formatting calls for openpyxl. Once the file is open, every sheet can be visited by name:

```python
wb = load_workbook('existing.xlsx')
for sheet_name in wb.sheetnames:
    sheet = wb[sheet_name]
```

A single sheet is reached with `wb.active` or `wb['SheetName']`. For structural edits, `sheet.insert_rows(2)` inserts a row at position 2, `sheet.delete_cols(3)` deletes column 3, and `wb.create_sheet('NewSheet')` adds a sheet. The xlsx skill in the excel-demo of anthropics/claude-agent-sdk-demos teaches this editing pattern, which is built on openpyxl's `load_workbook`.